An engineering manager, Hana, asks a junior developer to troubleshoot a failing Zoom recorder with Claude and then post the findings in the team's bug tracker. She wants to set up the ticket's headings in advance, so she needs to know what shape the answer will take.

The developer will use `/debug-zoom`, a skill in the partner-built Zoom plugin for Claude, found in the GitHub repository anthropics/knowledge-work-plugins. The skill specifies an output with five parts:

1. Most likely failure layer
2. Ranked hypotheses
3. Targeted fix steps
4. Verification checklist
5. Relevant skill links

The failure layer is the part of the integration that broke, such as auth, webhook or MCP transport. The hypotheses are plausible causes ordered by likelihood. Hana can copy these five items directly as the headings of her ticket.